**`desktop_ssh_sandbox_check_failed` event in Claude Desktop**

`desktop_ssh_sandbox_check_failed` is the OpenTelemetry event that Claude Desktop sends when the sandbox check fails in an SSH remote session. Its attributes include:

* `reason`: `cannot_start`, `unsupported`, `overridden`, or `unknown`
* `backend_kind`: `ssh`
* `sandbox_on`: `false` when Claude Code on the host reports no sandbox running, `true` when it reports one that Claude Desktop can't match to the organization's policy, and absent when Claude Code doesn't say

No event is sent for a start refused under `sshHostSandboxUnavailable`, or for a sandbox that passes the check and fails later. A missing event therefore doesn't prove that the sandbox runs.